# Glossary: five identifiers in Claude Sonnet 5.6 requests and responses

**`advisor_redacted_result`.** The block that carries advice from the advisor tool, which is in beta. When Claude Sonnet 5.6 uses that tool, the advice in this block is encrypted, and application code has no way to read it.

**`"drop_block"`.** A value for `thinking.block_binding.prefix_mismatch_behavior`, sent with the `thinking-binding-controls-2026-08-01` beta header. It's for edits to earlier turns that can't be avoided, which Claude Sonnet 5.6 otherwise rejects by default. One case is an MCP connector server whose name the model refused. The new name goes into `mcp_servers` and `tools`, and, mid-conversation, into the `server_name` of each `mcp_tool_use` block sent back. The setting stays on until that conversation ends. The API drops the failing thinking blocks, which can raise output tokens, so it's a stopgap.

**`eager_input_streaming`.** A per-tool flag. In Claude Sonnet 5.6 requests that use the `computer_toolset_20260801` toolset for computer use, set it to `true` on each user-defined tool that needs it. It replaces the `fine-grained-tool-streaming-2025-05-14` beta header, which returns a 400 error when paired with the toolset.

**`model_context_window_exceeded`.** The stop reason that Claude Sonnet 5.6 gives when a response fills the context window. Code written for Claude Sonnet 4, or for an earlier Sonnet model such as Claude Sonnet 3.7, needs this value added wherever it handles stop reasons.

**`str_replace_based_edit_tool`.** The name to give the text editor tool on Claude Sonnet 5.6, whose only accepted version is `text_editor_20250728`. An application arriving from Claude Sonnet 4 should strip its `undo_edit` code, and should upgrade to `code_execution_20260521` if it uses code execution.